**Polling an async task result in Zoom Revenue Accelerator**

When an integration needs the result of an asynchronous task in the CRM group of the Zoom Revenue Accelerator API, it polls for that result. The caller places the task's ID in the path and sends `GET /zra/crm/tasks/{taskId}` to the base URL `https://api.zoom.us/v2`. The Zoom plugin's endpoint inventory in anthropics/knowledge-work-plugins summarizes this call as "Poll async task result" and gives it the operation ID `getAsyncTask`.